An event planner's assistant sweeps dozens of venues for open dates, a job of several minutes. Clients keep thinking of additions, such as "also check Fridays". The developer appended that text to the last entry in `messages`, on top of Anthropic's sample Python loop for async tools on the Claude Messages API.

That shortcut conflicts with how the sample is written. Async tools let Claude answer a user's next message while a slow call runs, but the sample program sends a single user message at the start. Its `add_results` function, which adds tool results to the conversation, expects the last message to contain only results and rebuilds that message.

To accept more messages, store the client's text apart from the results. Then have `add_results` build every `user` message itself, with the text placed after the results. A new message should also end any wait in progress.